A podcast studio's Java service has Claude gather episode details through tools and write show notes. Long episodes get cut off mid-sentence, and the current fix is to restart the whole job with a bigger limit.

Restarting isn't needed with the SDK's tool runner (beta), the helper that drives the loop of tool calls. While it runs, you can change the output token limit. Depending on the SDK, you can also append messages, retry a turn, or edit a tool result before it is first sent. History is shortened by compacting the conversation.

In Java, calling `setNextParams()` inside the loop discards the message just yielded and sends the new parameters on the next iteration. When the stop reason is `BetaStopReason.MAX_TOKENS`, this retries with more room:

```java
runner.setNextParams(runner.params().toBuilder()
    .maxTokens(2048)
    .build());
```

Avoid editing anything the runner already sent, because such edits can fail.